SEP-932, the Model Context Protocol (MCP) governance proposal created on 2025-07-08, argued that the project's informal decision-making lacked four things. Transparency was missing, since community members could not clearly see how decisions were made. Contributors had no defined participation pathways for influencing direction. No formal structure provided accountability for resolving disputes. Ad-hoc processes also lacked scalability. This Specification Enhancement Proposal (SEP) warned that without formal governance the project risked ecosystem fragmentation, unclear or inconsistent technical decisions, reduced community trust and participation, and an inability to manage contributions at scale.